When a Slack bot receives no @mentions and no error shows up anywhere, one cause listed in Anthropic's Slack × Claude Managed Agents quickstart is that only one of two separate pages was configured. Delivery is set up on Event Subscriptions, which must be switched On, given a Request URL, and have `app_mention` added under "Subscribe to bot events." Permission is a different matter, handled under OAuth & Permissions → Bot Token Scopes. The scope there, which allows seeing mentions without making Slack send them, is `app_mentions:read`.